Every Friday, Mei reads her internal Q&A bot's replies next to a sheet of reference answers and ticks the good ones by hand. A Claude model can act as the judge for her, as in the end-to-end evaluation of the Claude Cookbook guide "Retrieval augmented generation" (July 2, 2024). The judge compares each Generated Answer (the pipeline's reply) with a Correct Answer (the reference). In the recorded run the judge was Claude 3.5 Sonnet, and it replied in XML with the reasoning first and the verdict after it:

```xml
<content>
<explanation>...</explanation>
<is_correct>true</is_correct>
</content>
```

Mei can count the `is_correct` values to get end-to-end accuracy, and she can read the `explanation` text whenever she wants to see why an answer received its verdict.